**`2026-10-21`: a Claude API version without sampling controls**

API version `2026-10-21` accepts none of the Claude API's three sampling parameters. `temperature`, `top_p` and `top_k` each produce a 400 error when they appear in a request, whatever value they carry. The rule covers all Claude models, from Claude Haiku 4.5 to Claude Fable 5.2, and it holds whether thinking is on or off. Per-model ranges for these fields exist only under the earlier version, `2023-06-01`.